**Handling unfamiliar workflow run errors in Managed Agents**

A client of the beta Claude Managed Agents API may receive a `workflow_run.status_ended` event whose error `type` is unfamiliar, because further error types may be added. In that case the field to depend on is `result.type` in the same event. Known error variants include `BetaManagedAgentsTimeoutWorkflowRunErrorObject`, `BetaManagedAgentsProgramWorkflowRunErrorObject` and `BetaManagedAgentsUnknownWorkflowRunErrorObject`. They belong to the union that explains an unfinished or never-created workflow run, `BetaManagedAgentsWorkflowRunErrorObject`.